**Review comments on a rollout memo for label blocking in Claude**

An IT lead drafted a memo announcing sensitivity label blocking, the beta feature on Claude Enterprise plans that blocks content by Microsoft Purview label. Four sentences need correcting.

> "Claude won't know that blocked files exist."

Some details stay visible. Listing a SharePoint or OneDrive folder reveals a blocked file's name, size, modified time, and link. An email that isn't blocked shows the name, type, and size of everything attached to it, even a blocked attachment.

> "Nothing Claude sets up can touch a blocked email."

An inbox rule created by Claude is an exception. It runs on later arrivals, blocked labels included, and may move them, copy them, mark them as read, or assign a category or importance. Such a rule can't delete, forward, or redirect email, and Claude is still blocked from reading the message.

> "Everything in Claude Desktop is covered."

Desktop extensions and local MCP servers that people add themselves aren't. Stopping them for people signed in to the organization means opening Organization settings > Plugins > Connectors (beta), choosing "Block all desktop extensions," and turning off "Allow local MCP servers." The memo should add that a policy on the computer can override those choices.

> "Once labels are on the list, they stay blocked."

This depends on the organization staying eligible. Moving off the Enterprise plan or enabling HIPAA makes label blocking unavailable. Existing entries may no longer be blocked, new labels can't be added, and removing entries is still allowed.